A print shop's order-tracking tool talks to Claude through containers on one host, which now holds both the old setup and its replacement. The freelancer maintaining it asks which folder to stand in and whether one command finishes the shutdown.

The old setup is a Docker Compose install of a Claude Enterprise MCP tunnel marked "This is a beta tunnel". Stopping it takes two actions, after the old connectors have been removed. First, from the old install's directory:

```bash
docker compose down
```

The directory matters, because the same command run in the `mcp-tunnel-3` directory acts on the new install. Second, remove the old install's renewal job from the host's schedule. If the old tunnel has several installs, the freelancer repeats both actions for each of them.